A wedding photographer bought a domain with her own name two years ago and never built a site for it. Her portfolio already lives on a Notion page, and she would like clients to reach it by typing her domain instead of a long link.

Domain for Anything by WeInc, a plugin listed in the Claude marketplace, is made for this case. It points a domain that the user owns at something the user already has, such as a Notion page, Linktree, Shopify store, booking page, Google Doc or a page made in Claude. The setup is requested directly in chat. The domain is served over secure https, and the photographer has one DNS change to make: a single record added at the company where she bought the domain. She needs a WeInc account, which she can create free when Claude asks her to sign in.